**Q: How should I budget cache breakpoints when designing an agent on Messages API message threads?**

Plan for at most 4 `cache_control` breakpoints on any request that has `thread` (beta header `message-threads-2026-08-12` on every request). A fifth returns a 400 `thread_unsupported_request`. Two kinds are easy to miss. The top-level `cache_control` counts as one, and the breakpoints on the create request's `system` and `tools` count again on every continue request, even though a continue request leaves those fields out.

Suppose the request that creates the thread has two breakpoints in `system`, one in `tools` and a top-level `cache_control`. Each continue request then reaches 4 with its own top-level `cache_control`, and one more on a message block is the fifth. The error comes before the model runs, so it uses no tokens.